**Q: Which Claude Platform knobs look like optimizations but won't lower my spend?**

Three show no saving in Anthropic's figures.

Raising `max_tokens` is a quality lever. At 64,000, cost per solved task did not go up, and one coding benchmark solved up to 57 points more tasks, while another benchmark gained nothing.

The advisor, where the working model makes extra calls to an advisor model, cost about 2.1 times as much as the model alone on a coding benchmark.

Fast mode buys speed. It bills at twice the standard token prices and delivers up to 2.5x higher output tokens per second, with no quality cost.